`ANTHROPIC_CONFIG_DIR` fixes the case where a Claude API SDK reads a different config folder from the Anthropic CLI (`ant`) and so misses the login. Such a miss surfaces as a 401 or a credential error. Run `ant auth status`, copy the `Config dir` it shows, and assign that path to the variable.

```sh
ant auth status
export ANTHROPIC_CONFIG_DIR="<Config dir from the output>"
```